**Sorting out the AWS options before a first Claude request**

A team that wants Claude on AWS has several offerings to tell apart. Two questions separate most of them: who operates the infrastructure, and which API the code calls.

| What you want | Offering |
| --- | --- |
| The Messages API on infrastructure that AWS manages | Claude in Amazon Bedrock, on the `bedrock-mantle` endpoint |
| The `InvokeModel` or `Converse` API | Claude on Amazon Bedrock, on the `bedrock-runtime` endpoint |
| A service that Anthropic operates, billed through AWS Marketplace | Claude Platform on AWS |
| Agents running on Amazon Bedrock | Claude Managed Agents for Amazon Bedrock |

The first row is Claude in Amazon Bedrock. Its requests go to `/anthropic/v1/messages`, and both authentication and billing are AWS-native. The request has the Messages API shape already used with the Claude API, so the format carries over.

What distinguishes this offering is zero operator access, meaning that nobody at Anthropic can reach the inference infrastructure. An application that handles sensitive work can therefore be built wholly within the AWS security boundary. Claude Platform on AWS differs on the operator question, since Anthropic runs it.

Model access is a separate check, because Amazon Bedrock decides the criteria one model at a time. Six models are open to any Amazon Bedrock customer: Claude Haiku 4.5, Claude Sonnet 5, Claude Opus 4.7, Claude Opus 4.8, Claude Fable 5 and Claude Fable 5.1. If the project depends on a model outside that list, look up its criteria on the Amazon Bedrock model access page in the AWS console.